A "strategy notes" panel is the next feature for an event-planning app written in Go. It should show organizers the guidance that the stronger model gave the faster one. The developer finds the right block in the response, yet there is no readable text in it.

The app uses Claude Platform's advisor tool (beta, header `advisor-tool-2026-03-01`), where an executor model consults an advisor model mid-generation. Advice arrives in an `advisor_tool_result` block within the response's `content`, spelled `Content` in the Go and C# SDKs.

The cause is the advisor he picked. `claude-opus-5-6` returns encrypted advice: the executor can read it, and the application can't. For advice his own code can read, he sets the `model` of the `advisor_20260301` tool to `claude-opus-4-8`, checking that it forms a valid pair with his executor model.